Amélie handles marketing for an agency whose buyers read different languages. A townhouse has a Dutch advertisement, and she needs French and English versions that stick to the details already recorded for that house in Omnicasa, the agency's real estate CRM. She also wants to read everything before it is stored.

The `listing-texts` skill in the Omnicasa plugin for Claude fits both needs. It writes, rewrites or translates Omnicasa property ad texts and descriptions in Dutch, French and English. Its material is the property's own data, and it saves the texts after approval.

Amélie signs in with her Omnicasa account and asks Claude to translate the townhouse description into French and English. She reads the results and approves them, and saving follows that approval. For a property with no ad yet she can ask for a new text, and for a dated one a rewrite.